**My chat app ignores the user while a background tool runs. Is that unavoidable?**

*Someone types a follow-up and nothing happens until the job finishes or times out.*

It's avoidable: stop waiting as soon as the user sends a message. An async tool loop on the Claude Messages API, built like Anthropic's tutorial, waits in two places, and both need the interruption.

One is a hold, where Claude has called only the `wait` tool while a call is running and the loop leaves that wait call unanswered for now. The other comes after Claude ends its turn with a call still running. The tutorial program blocks for up to 600 seconds in a hold and up to 1800 seconds after an ended turn. Anthropic's async tools guidance on answering a wait call and on continuing after Claude ends its turn says what to send in each case.